Before writing any application code for a warehouse inventory chatbot, a developer wants to try a few hand-written cURL requests to Claude using his Azure identity. He needs a quick way to get a token from his terminal, and he also wonders whether each teammate must install the same tool.

The Azure CLI covers the first need. For Claude in Microsoft Foundry, it can obtain Microsoft Entra ID tokens, which are one way to authenticate to Foundry:

```bash
az account get-access-token
```

As for teammates, the Azure CLI is an optional prerequisite. The required ones are an active Azure subscription, access to the Foundry portal, and an Azure RBAC role such as Foundry User or Cognitive Services User on the Foundry resource. One case does call for the CLI: Anthropic's example Ruby token provider for Entra ID gets its tokens from it.